Using a cloud provider instead of self-hosting a voice engine, so as to move faster, was Claude's suggestion to one entrant in the Built with Opus 4.7 hackathon whose initial instinct had been to host it himself. "What I value most about Claude is it's not just a code generator, but a thought partner helping me see options I'd otherwise miss," he says. His advice to builders follows from that: treat Claude as a thought partner rather than only a coding agent. The entrant was Bedirhan Keskin, creator of the first-place project Medkit.